**The same click, before and after the computer use upgrade**

A left click at (500, 300) arrived in this form from the beta `computer_20251124` tool:

```json
{"type": "tool_use", "id": "toolu_01A9r5kQm2LxWc7vT3nZ4bJs", "name": "computer", "input": {"action": "left_click", "coordinate": [500, 300]}}
```

Claude now sends it like this:

```json
{"type": "tool_use", "id": "toolu_01A9r5kQm2LxWc7vT3nZ4bJs", "name": "left_click", "toolset_name": "computer", "input": {"coordinate": [500, 300]}}
```

Only the action's location and the added toolset label differ, and the remaining input fields are the same. A response may hold several such blocks, all of which must be handled. Code written for the second form, produced by `computer_toolset_20260801`, switches on `name` with `toolset_name` because `input.action` no longer exists.